After upgrading a Ruby chess-coaching app from Claude Opus 5 to Claude Opus 5.6, its maker wonders whether Claude is still thinking as deeply about each position. The requests are unchanged apart from the model name, and they never set an effort level.

The default did change. On Claude Opus 5.6, Claude Sonnet 5.6 and Claude Opus 5.5, thinking is always on and its depth is controlled with `output_config.effort`. That setting defaults to `medium` on those three models, whereas Claude Opus 5 defaults to `high`. A request that leaves effort out therefore ran at `high` before the upgrade and runs at `medium` after it.

To keep the earlier level, the app sets `output_config.effort` to `high` explicitly in its Anthropic Ruby SDK requests. A thinking budget is no substitute: on these three models it returns a 400, as does `{ type: "disabled" }`.